A `schedule` on a Claude Managed Agents (beta) scheduled deployment, which launches agent sessions at recurring times, is evaluated by literal wall-clock matching. The hour and minute in the cron expression are compared with the local clock of the configured timezone. With `"0 20 * * *"` and `America/New_York`, the deployment fires at 8:00 PM local time under EST and under EDT alike. One caveat applies on changeover days: nonexistent local times are not triggered, and repeated local times fire twice.